`content_block_delta` events are used by only one of the two web search blocks in Anthropic's example Claude Messages API stream on Claude Opus 5.6. The `server_tool_use` block, which is the search call, received its input through a series of them. The `web_search_tool_result` block received none: its `content` array of results was already present in `content_block_start`, and the next event for it was `content_block_stop`.